The support lead at a tutoring marketplace keeps getting tickets that say only "I can't get into my lesson." She asks engineering for logs that name a likely cause.

The Session Join Pattern example in the Zoom plugin, a partner-built Claude plugin in Anthropic's knowledge-work-plugins repository, diagnoses failed joins in the web Zoom Video SDK by reading the error's text:

```javascript
const errorMessage = error.reason || error.message || 'Unknown error';

if (errorMessage.includes('signature')) {
  console.error('Invalid signature - regenerate JWT');
} else if (errorMessage.includes('Session')) {
  console.error('Session not found - host may not have started');
} else if (errorMessage.includes('password')) {
  console.error('Invalid password');
} else if (errorMessage.includes('Permission')) {
  console.error('Permission denied - check camera/mic access');
}
```

Text containing "signature" points to an invalid signature, so the JWT, the server-generated token used to join, should be regenerated. "Session" means the session was not found and the host may not have started it. "password" indicates a wrong session password, and "Permission" calls for checking camera or microphone access.